**Review briefing: checking SDK calls in a Zoom Contact Center iOS app**

A developer reviewing an iOS app built on the Zoom Contact Center SDK can compare it with the iOS SDK lifecycle reference in the contact-center skill of the partner-built Zoom plugin, which is kept in Anthropic's knowledge-work-plugins GitHub repository. The reference treats five topics: context initialization, service initialization, lifecycle bridging, the rejoin flow and cleanup. Two of them are lists of named calls that are quick to verify.

Lifecycle bridging means passing iOS app delegate callbacks on to the SDK. Four pairs should be present:

| App delegate callback | Forwarded to |
|---|---|
| `applicationDidBecomeActive` | `appDidBecomeActive` |
| `applicationWillResignActive` | `appWillResignActive` |
| `applicationDidEnterBackground` | `appDidEnterBackgroud` |
| `applicationWillTerminate` | `appWillTerminate` |

The third target deserves attention, because the Zoom plugin writes it as `appDidEnterBackgroud`, without the "n" that appears in `applicationDidEnterBackground`.

The order of calls on the service is the second item to check. Once the `ZoomCCItem` object has been prepared, the app should obtain the service instance and assign its delegate. A call to `initialize(with:)` comes next, followed by `login()` in the cases that require it. The sequence closes when the app calls `fetchUI` and pushes the view controller that comes back.